Message Batches API availability spans three platforms: the Claude API, Claude Platform on AWS, and Claude Models on Google Cloud (Anthropic managed). On each of them the feature is stable, works with the Messages API, and supports all models. A batch groups Messages requests so that they are processed asynchronously, each one independently of the others. Managed Agents is the exception in API support, since batch processing is not available for it.